Anthropic's strong recommendation for any new Azure Key Vault key used with Claude's customer-managed encryption keys (CMEK) is 256-bit, hardware-protected AES, and following it takes a Premium vault. A Standard vault can't hold that key and is limited to software-protected RSA, which Premium also accepts. Hardware-protected RSA is Premium only. RSA keys of either kind must be at least 3072 bits. The matching `--kty` values are `RSA` for software-protected RSA, `RSA-HSM` for hardware-protected RSA, and `oct-HSM` for AES.